**Worked example: one employee's afternoon with UKG Anywhere for Claude**

An employee at a company that uses the UKG Anywhere plugin for Claude has three errands: planning a vacation, finding a colleague and understanding a paycheck. Each errand falls to a different skill in the plugin.

**Planning the vacation.** The employee asks for the current vacation balance and how it built up. The time-off-skill, shown as Time Off & Accruals, checks balances in UKG and reviews how leave was earned or used, which is called accrual history. The same skill then submits the vacation request, as it would a PTO (paid time off) or sick request. Later, the employee can ask it for the status of that request.

**Finding the colleague.** Before leaving, the employee wants to email a teammate and confirm who that teammate's manager is. The ukg-directory-skill covers both points, since it supplies work email addresses and answers who reports to whom. It also handles identity, employment details, work location, team rosters and org charts. Its scope is read-only directory questions.

**Understanding the paycheck.** The employee asks to see the last three pay statements and the total for the quarter. The employee-pay-statement-skill shows the pay statements of the signed-in employee in UKG. It can return the latest statement or the last N, where N is three in this case, along with pay for a month, quarter, year or date range, and totals. A follow-up about a deduction line also fits, because the skill explains earnings, deductions, taxes and taxable wages.